A smart-home assistant lets Claude call tools that adjust lights and thermostats. One turn ends unfinished with several tool calls in it and no token to resume from. The developer wants to send a new message asking Claude to carry on, and wonders what to do about the pending calls.

The assistant uses Resumable Messages, a Claude Platform beta with the header `resumption-2026-10-08`. Before a new `user` message goes out in place of a resumption token, the turn has to be prepared. Every `tool_use` block needs a matching `tool_result`, and those results go at the start of the `user` message. Skipped calls are the exception and get no result.

A refusal changes how the results are produced. In that case the developer doesn't run the calls, so no light or thermostat changes, and sends error results for them instead.